**Decision guide: a fast chat agent on the Claude API**

A chat user waits for the whole answer, so the number to minimize is median (p50) time to last token (TTLT). The choices below reflect the eval in the Claude Cookbook's latency optimization guide of November 2, 2026, which required 95% accuracy. Latency varies with service conditions, and a rerun may give different timings.

**When speed is the priority**, the pick was Opus 5.5 at low effort with fast mode (faster output at twice the price), prefetch and bigger pages. It reached a p50 TTLT of 2.3 seconds, scored 96.9%, and cost about $0.056 per task.

**When cost is a constraint**, the suggestion was Sonnet 5.5 at medium effort with prefetch. At $0.0162 per task against $0.0557, it cost about a third as much and scored 97.1%. The trade was roughly 1.6 seconds at p50, 3.9s instead of 2.3s.

**When deciding which loop change to try**, look at prefetch, which fetches data in advance so that the agent skips its first lookup. Most of the p50 gain across models came from it. Opus 5.5 at low effort with fast mode got about half a second faster at p50, which is a large share of the wait when a task takes only a few calls.

**When tempted to adjust the Sonnet 5.5 option**, check accuracy again, because the margin was narrow:

| Sonnet 5.5 effort | Result against the 95% bar |
|---|---|
| Low | Missed in all four loop variants (93.8–94.9%) |
| Medium | Cleared only with prefetch alone (97.1%) or bigger pages alone (95.9%) |
| High | Cleared in all four (97.5–98.1%) |

Bigger pages is an option on the agent's lookup tools. Combining it with prefetch at medium effort put Sonnet 5.5 at 94.7%, under the bar.